The `ant` CLI, Anthropic's command-line tool, gives its `--limit` flag two meanings across Admin API user-management lists for Claude Enterprise. On a member list or an invite list, the number is the total count of results returned. On a group list or a role list, the number is the page size instead. The resource being listed decides which reading applies.